**Making organization events stop**

To end deliveries to a URL registered for organization webhooks (Claude API, beta), either disable the endpoint or delete it through the Admin API. Disabling is an update with this body:

```json
{"state": "disabled"}
```

Deleting is `DELETE /v1/organizations/webhooks/{webhook_endpoint_id}`. Unsubscribing from everything at once by sending no event types won't work, because an update with an empty `enabled_events` list leaves the endpoint's previous types in place.